**Q: WebSocket watch in Claude Code dies with `could not resolve <host>`. I'm behind a proxy. Fix?**

Have the proxy look up the hostname. On Claude Code v2.1.319 or later, set `CLAUDE_CODE_PROXY_RESOLVES_HOSTS` to `1` and restart Claude Code with that value in place:

```bash
export CLAUDE_CODE_PROXY_RESOLVES_HOSTS=1
```

Then ask Claude to start the Monitor tool watch again. One caution applies to any watch behind a proxy: Claude Code doesn't check the address the proxy finds, so the watch can reach a private, link-local, or cloud-metadata address unless the proxy blocks it.